**The agent says it saved the file, but my list call finds nothing**

*Claude Managed Agents tells me the chart data is in `/mnt/session/outputs/`. My handler fires on the idle event and gets an empty list. Did the file get lost?*

Probably not. There is a brief indexing lag, roughly 1-3 seconds, between the `session.status_idle` event and the moment output files appear in `files.list`. A handler that lists files the instant the event arrives can land inside that window.

Retry once or twice when the result is empty. If it stays empty, check the other requirements: the call should pass the session ID unchanged as `scope_id` together with the `managed-agents-2026-04-01` beta header, the agent needs the `write` or `bash` tool to create files, and a self-hosted sandbox has no `/mnt/session/outputs/` at all.